**Getting Claude-ready messages from an MCP server**

A client connected to an MCP server can ask it for a list of messages that is ready to pass straight to Claude. The content is defined on the server as a set of user messages and assistant messages, so the client doesn't have to write it. In MCP, the thing being requested here is a prompt, and each request for a prompt is answered with a message list.